**Design note: putting checks between Claude and the browser**

*Goal.* We want Claude to enter weekly figures into an inventory web application that exposes no programmatic interface. The browser toolset in the Anthropic Python and TypeScript SDKs (beta) suits this, because it lets us build an agent that works in a web browser. The sibling computer toolset does the same for a desktop.

*Who owns what.* We supply the browser and the driver, meaning the component that operates it. The SDK connects Claude to that browser, and its tool runner can take care of the agentic loop, the repeated exchange of tool calls and results.

*Path of a call.* When Claude issues a browser call, the SDK first applies the checks we have configured. A call reaches the driver only if it passes. The driver carries out the action and returns something, and the SDK turns that return value into the `tool_result`. Our driver does not have to assemble the `tool_result` itself.

*Checks we will configure.* Two of the available kinds apply to this project:

- A URL policy for `navigate`, which governs the addresses that call may go to.
- An approval callback, which gives our own code a say before a call proceeds.

*Why this placement matters.* The SDK runs the checks ahead of the driver, so a `navigate` call that fails the URL policy is never sent to the driver. The checks it runs are the ones we configure, which makes writing them part of our work on the project.